A contractor joins a bike-share company to build a support-ticket sorter. He has the Google Cloud project ID and the `roles/claude.user` role, but his config still has an empty slot for a second identifier, and he doesn't know where to look it up.

The missing value is the workspace ID. On Claude Models on Google Cloud (Anthropic managed), the Claude API that Anthropic runs behind a Google Cloud project, calls need both a project ID and a workspace ID. The latter begins with `wrkspc_`, as in `wrkspc_01AbCdEf23GhIj`, and is shown in the Claude Console at **Settings > Workspaces**.

His role won't get him there. Among the three predefined IAM roles, only `roles/claude.admin` on the project opens the Claude Console. Anyone who can't open it asks a person who can, so he messages the project's admin to send him the ID.